When a tunnel token may have leaked, an operator needs that token to stop being valid. For MCP tunnels, a research preview feature of Claude Platform, the action that accomplishes this, and also detaches the domain, is archiving the tunnel. It is available through the API as well as in the Claude Console, where it is performed from the **MCP tunnels** list.